**Q: How can the safety check in Claude Code's auto mode get things wrong? I'd like to know the failure cases before relying on it.**

It can err in both directions, by Anthropic's own account. The check is a classifier that reviews each tool call before it runs. It may still allow some risky actions, and Anthropic gives two examples of when: if the user's intent is ambiguous, or if Claude doesn't have enough context about your environment to know that an action might create additional risk. It may also occasionally block benign actions, stopping something harmless. When announcing auto mode in March 2026, Anthropic said it would continue to improve the experience over time.